A deduction of up to 20% that could reduce federal tax significantly is left out of a sample quarterly estimate for a sole proprietor, and the omission is disclosed. The assumptions entry reads "QBI deduction (up to 20%): not applied — could reduce federal tax significantly", where QBI stands for qualified business income. That entry belongs to the quarterly estimate example in tax-season-organizer, one of the skills in Anthropic's Small Business plugin.